Two cloud engineers at a retail group, one working on AWS and one on Azure, are each setting up their own encryption key for a Claude workspace. Both ask how to tie the key to just that workspace's data.

The value involved is `compartment_id`, a read-only attribute of the `anthropic_beta_workspace` data source in the Anthropic Terraform provider (public beta). It identifies the Workspace's encryption compartment.

The AWS engineer, configuring an AWS KMS customer-managed encryption key (CMEK) that isn't bound to a user profile, references `compartment_id` in the KMS key-policy condition so the key is scoped to this compartment. The Azure engineer has nothing to add: on GCP and Azure, Anthropic enforces the compartment binding automatically, and the value need not appear in the key configuration. The CMEK integration guide lists the required key configuration.